**The pause after plan approval in screen reader mode**

Right after you approve a plan in Claude Code's screen reader mode, screen updates pause for one second, or `1000` milliseconds, by default. You can change the length of that pause, though it never exceeds ten seconds: `10000` is the ceiling. On v2.1.288 and newer, the millisecond count comes from the environment variable `CLAUDE_AX_ANNOUNCEMENT_HOLD_MS`. A value written into project or local settings is not honored, so export it in your shell instead:

```bash
export CLAUDE_AX_ANNOUNCEMENT_HOLD_MS="5000"
```